Five people run a small film festival: three hold Standard seats on its Claude Team plan and two hold Premium seats. Their developer is building a tool that writes program blurbs for submitted films. A sixth hire gets a Premium seat next week, partway through the billing month, and the developer has penciled in a bigger API budget for that same day.

The increase comes later. A Team plan's monthly Claude API credits pool $20 USD per Standard seat and $100 USD per Premium seat, up to $500 USD. Three Standard seats and two Premium seats yield $260 USD a month. Each credit is based on the seats at the start of that billing month, so the current month remains a $260 USD month. The added Premium seat raises the next month's credit to $360 USD.